Diego is adding an "undo to here" button beside each user turn in his documentation-editing app, which runs on the Python Claude Agent SDK. He knows how to roll files back, but the rollback call asks for a message identifier and he is unsure where to get one.

The identifier is the `uuid` field on `UserMessage`. Version 0.1.17 of the Python SDK added it to give direct access to the message identifiers needed for file checkpointing, the feature that reverts a session's file changes to an earlier checkpoint. Checkpointing itself arrived in 0.1.15, with the `enable_file_checkpointing` option in `ClaudeAgentOptions` and the `rewind_files(user_message_id)` method on `ClaudeSDKClient` and `Query`.

On 0.1.17 or later, Diego stores each `UserMessage`'s `uuid` with its button and passes that value to `rewind_files()` when someone clicks.